An encryption key needs stored data to act on. When a Claude Platform workspace runs under legacy zero data retention (Legacy ZDR), Anthropic keeps neither the prompts you send nor the responses you receive. That leaves no such content for a key of your own to encrypt, which is why customer-managed encryption keys (CMEK) are unavailable in any Claude Platform workspace that stays on Legacy ZDR.